**Subscribing to storage events on a bucket that is already broken**

Suppose a customer-owned storage bucket began failing last week, and the storage events were added to a Claude API organization webhook endpoint (beta) only today. The failure event might never be delivered, though the Admin API shows `status.healthy` as `false`. A brief outage hides better. When writes stop and resume between one daily check and the next, `status.healthy` doesn't change, and the endpoint might receive neither `external_storage.failed` nor `external_storage.recovered`.